The policy-diff skill in Anthropic's claude-for-legal repository directs Claude to investigate when a rule shows a red flag that it may not be in force, such as being more than 12 months old. Claude checks through a research MCP (a connected research tool), through web search if that is enabled, or at the Federal Register docket. It looks for delays, stays, injunctions, rescission proposals, vacatur or amendments. If the check confirms that the rule is in force, Claude proceeds with comparing it against policy.